`client.beta.agents.create` in the Python SDK creates an agent for Claude Managed Agents (beta), and it can pin the agent to US inference when `model` is a dictionary containing `inference_geo`. The returned agent carries the pin on its model object, readable as `agent.model.inference_geo`. The call below uses `claude-opus-5-6`.

```python
agent = client.beta.agents.create(
    name="Geo-pinned assistant",
    model={
        "id": "claude-opus-5-6",
        "inference_geo": "us",
    },
    system="You are a helpful assistant.",
)

print(f"Inference geo: {agent.model.inference_geo}")
```